**`"global"`, `"us"`, `"eu"` and `"us-east5"` as SDK region values**

`"global"`, `"us"`, `"eu"` and region names such as `"us-east5"` are the kinds of region value that an Anthropic SDK client takes for Claude Models on Google Cloud (Google managed), the offering that Google operates within Agent Platform. Each kind maps to an endpoint type. `"global"` selects the global endpoint, which is the recommended one. `"us"` and `"eu"` each select a multi-region endpoint. A specific region name selects a regional endpoint. The value is passed at the moment the client is created.